When Claude asks to click a link or read a page, who performs the action, and who keeps the content? The developer's application performs it, because Anthropic executes no browser actions. Anthropic keeps page content only to the extent of standard API handling. This arrangement is what "client-side" means for the browser use tool (`browser_toolset_20260801`), and it forms the detail attached to the tool's eligibility for zero data retention (ZDR). Covered Models remain subject to ZDR restrictions.